**The Four Tool Groups of mcp-server-fhir Compared**

mcp-server-fhir, the experimental SMART-on-FHIR connector in Anthropic's `healthcare` plugin, sorts its tools into four groups that differ in annotation, prompting and permission.

| Group | Tools | Behavior |
|---|---|---|
| Auth/session | `connect({base_url?, client_id?, bearer_token?, scope?})`, `connect_complete({callback_url})`, `disconnect()` | Always prompt |
| Read | `status()`, `capability()`, `search_patients`, `get_patient`, `search_conditions`, `search_observations`, `search_medication_requests`, `search_allergies`, `search_document_references`, `get_document_content`, `search_resource(type, params)`, `read_resource(type, id)` | Annotated `readOnlyHint` |
| Local file write | `save_document_for_extraction(doc_ref_id)` | No `readOnlyHint`, so it prompts |
| Write | `create_resource(type, body)`, `update_resource(type, id, body)` | Annotated `destructiveHint`; 403 without a write scope |

The two groups that write have different targets. `save_document_for_extraction` writes a binary attachment to a temporary-directory file whose location the server chooses, with mode 0600, and returns the path for an external extractor, the plugin's `doc-extract` skill, which includes OCR. The caller deletes the file afterward. PDFs and images are recovered this way. The tool accepts any content type, and an unknown type receives a file extension sniffed from its magic bytes or derived from its subtype.

`create_resource` and `update_resource`, in contrast, create and update FHIR resources. They return 403 unless `connect()` was passed a write scope such as `user/*.cruds`, and they should not be pointed at a production EHR, because the server is pre-release and not validated for clinical use.

Two operations are absent from every group. mcp-server-fhir has no DELETE and no bulk export (`$export`); reads happen resource by resource and are scoped by the clinician's auth only.